**Stages in PwC's Adoption of Claude Code, as Told by Ussama Baggili**

In a customer Q&A with Anthropic, PwC partner Ussama Baggili traced how his use of Claude Code widened. He gave the order of events without dates.

1. **Coding.** Baggili's group began with coding, which he called the obvious entry point.

2. **Analysis.** He then found Claude Code strong at working through a problem before any code is written, and he applied it to legacy client systems that lacked documentation.

3. **Systemizing proposals.** Seeing that result, he asked whether Claude could also take on daunting work that people didn't care to do. He and his team began systemizing PwC's proposals and offerings, using Claude skills and Claude plugins to package them into one way of working.

4. **An executive assistant.** That packaging yielded what Baggili describes as essentially an executive assistant in Claude Code. In his words: "If you give me any question, I give it to my executive assistant and it spits out a deck with our branding, diagrams, workflows, and content—in minutes."

5. **State at the time of the Q&A.** A training rollout covering 30,000 people was underway across PwC.

6. **What remained open.** Baggili said the idea was becoming global. The question he posed was how to extend it to all of PwC's offerings, for the firm's 400,000 people, and reproduce the success it was seeing in the US.